**Our platform team has a service account in a shared "tools" workspace. Can CI use it to run `ant apply` for agents we first applied in another workspace?**

Only if that identity reaches the organization and workspace recorded in your lockfile. `ant apply`, the `ant` CLI command that creates and updates Claude API resources from files, writes both values into the `origin` block of `claude-lock.json` on its first run. It refuses credentials that resolve to any other organization or workspace, so an identity that lands in the tools workspace is turned away.

Open the lockfile, note the organization and workspace, and give CI an identity that reaches them. For the login itself, use Workload Identity Federation, where the job presents an identity token, rather than storing an API key in CI.